# Worked example: one analyst's day on a Claude for Government allowance

Dana has a long contract to review in the morning and a meeting agenda to draft in the afternoon. She works in Claude Desktop with a Claude for Government account. Her allowance is not a message count: each message uses an amount proportional to the work of answering it, so long conversations and lengthy outputs cost more than a short question in a new conversation.

**Before the first message.** Dana selects her model up front. Switching the model or the **Effort** level partway through a long conversation can consume extra allowance, so she settles both in the model picker first.

**The contract.** She attaches the long file and names the part that matters: "Read the termination section. Summarize it in one page for our program manager." That opening message states what she wants, who will read it and how long it should be, which spares her rounds of back and forth. Had she needed only two paragraphs, she would have pasted just those.

**The follow-ups.** Claude rereads the conversation whenever a message is sent, so the allowance drains faster as a conversation grows. Dana completes the review in one sitting, because the first message in a long conversation after a break can use much more.

**The agenda.** After lunch she leaves the contract conversation alone. The agenda is unrelated and needs none of the earlier messages, so she opens a new conversation. It is also simple work, which suits a smaller model or a lower **Effort** level, and she makes that choice before typing her request.